**Incident review: two actions that nobody approved**

This is a hypothetical review of a support-triage agent built on Claude Managed Agents, in beta on Amazon Bedrock.

**What happened.** In one session the agent called a ticket-closing tool that hadn't existed when the agent was set up. Later it deleted a stored memory. Neither call waited for a person.

**The new tool.** The agent's MCP server was an AgentCore Gateway, which is what an MCP server is on Amazon Bedrock. The agent named it by ARN instead of by URL, and the gateway held the tools' credentials and set their names. Another team had added the ticket-closing tool to that gateway. An MCP toolset's permission policy extends to tools that its gateway adds later. This toolset's policy was `auto`, under which a call can run without approval, so the new tool could run as well.

**The deleted memory.** Memory stores aren't mounted as directories on Amazon Bedrock, so the agent used `memory_toolset_20261030`. No policy had been set on it, and the memory toolset defaults to `always_allow`, which covers deletes as well as writes.

**Why it went unnoticed.** Nobody had checked which policies were saved. Each toolset's `default_config.permission_policy` appears in the response to creating or updating the agent.

**Actions.**

- Set this on both toolsets, and set `{"type": "always_ask"}` on each `configs` entry that names another policy:

```json
{"default_config": {"permission_policy": {"type": "always_ask"}}}
```

- Send the complete `tools` value in that update, because an update replaces it.
- Archive existing sessions and start new ones, because the update doesn't reach them.
- Read back agents created in the Amazon Bedrock console, which sets its own values.